**How do I look up my Managed Agents environments in Go, either all of them or just one?**

Both calls live on `client.Beta.Environments` in the Anthropic Go SDK, as part of the Managed Agents beta. An environment is the object a session references through its `EnvironmentID`, and its ID looks like `env_...`. `List` returns your environments, and `Get` retrieves a specific one by ID:

```go
environments, err := client.Beta.Environments.List(ctx, anthropic.BetaEnvironmentListParams{})
if err != nil {
    panic(err)
}

env, err := client.Beta.Environments.Get(ctx, environment.ID, anthropic.BetaEnvironmentGetParams{})
if err != nil {
    panic(err)
}
```

Each method has its own params type, passed empty here: `BetaEnvironmentListParams` for listing and `BetaEnvironmentGetParams` for retrieval. Only `Get` takes the environment ID as a positional argument.